A helpdesk tool labels each ticket with one word while the support rep watches. The developer has measured it at `low` effort on Claude Haiku 5.5, and the label still arrives too slowly.

Turning off thinking fits this case. On the Messages API, Claude Haiku 5.5 and Claude Opus 5 both take `thinking.type` `disabled`, only at `high` effort or lower. Claude then does not think at any point in the turn, and the response holds only text and tool calls. In Python:

```python
client = anthropic.Anthropic()

response = client.messages.create(
    model="claude-haiku-5-5",
    max_tokens=1024,
    thinking={"type": "disabled"},
    messages=[{
        "role": "user",
        "content": "Label as billing, bug, or feature request: I was charged twice.",
    }],
)
```

With this value, `thinking` accepts no other field.